**I assumed a Stop hook in Claude Code could keep blocking forever until my tests pass. Mine gave up after a handful of tries. Why?**

By default a Stop hook can't block indefinitely. Claude Code caps how many consecutive times a Stop or SubagentStop hook may block the turn from ending, and the default cap is 8. Past that, Claude Code overrides the hook and ends the turn anyway.

The limit is controlled by `CLAUDE_CODE_STOP_HOOK_BLOCK_CAP`. If your hook legitimately needs more iterations to resolve, raise the number. Setting it to `0` disables the cap altogether.

```json
{
  "env": {
    "CLAUDE_CODE_STOP_HOOK_BLOCK_CAP": "20"
  }
}
```

That block goes in a `settings.json` file such as `~/.claude/settings.json`.